# Decision guide: approaching the Claude Marketplace as a buyer or as a seller

Anthropic describes two routes into the Claude Marketplace, and the right one depends on whether an organization wants to purchase a solution or offer one.

**Question 1: Do you want to buy or to sell?**

If the goal is to sell, the route is to apply as a partner. Anthropic's prompt for this group reads: "Looking to sell on Marketplace instead? Apply as a partner". If the goal is to buy, continue to the next question.

**Question 2: Does your organization have an existing Anthropic spend commitment?**

A spend commitment is a commitment to spend with Anthropic. When an organization already has one, it can apply some of it toward Claude-powered partner solutions. The step to take is to reach out to the organization's Anthropic account team, which is how a buyer gets started.

**Question 3: Does the purpose match what you are trying to do?**

Anthropic states that the Marketplace lets organizations use part of an existing commitment to purchase solutions from Anthropic's customers in order to simplify procurement and consolidate AI spend. An organization with either of those goals can raise it in the conversation with its account team.

| Goal | Condition | First step |
|---|---|---|
| Buy Claude-powered partner solutions using a commitment | Existing Anthropic spend commitment, some of which can be applied | Contact the Anthropic account team |
| Sell on the Claude Marketplace | Wanting to sell instead of buy | Apply as a partner |